To point a Messages API request at Claude Opus 5.6, Python and TypeScript programs can supply a plain string, `"claude-opus-5-6"`. Several other Anthropic SDKs offer a named constant for the same model, as these request fragments show:

- Ruby: `model: Anthropic::Model::CLAUDE_OPUS_5_6`
- PHP: `model: Model::CLAUDE_OPUS_5_6`
- Java: `.model(Model.CLAUDE_OPUS_5_6)`
- Go: `Model: anthropic.ModelClaudeOpus5_6`
- C#: `Model = Model.ClaudeOpus5_6`

The Java, PHP and Ruby constants are upper case, while the Go and C# constants use mixed case.